**After my code fills in a form field, how do I show Claude what the page looks like now? Do I have to wait until it asks?**

You can volunteer it. With Claude's browser use tool (`browser_toolset_20260801`), your executor, meaning the code that carries out each call, may put an `image` block in the result next to the usual text. Typically that image is a screenshot captured after the action, and it delivers the outcome with no separate `screenshot` call.

The exception is tab management: results for `new_tab`, `list_tabs`, `switch_tab`, and `close_tab` can't carry an image, because each is exactly one `browser_state` block. When a turn holds several calls, attach the screenshot to the last result that isn't a tab-management call.